"No silent supplement" is a rule in the wage-hour-qa skill of Anthropic's employment-legal plugin (anthropics/claude-for-legal). It applies when the configured legal research tool, whether Westlaw, CourtListener or a firm platform, returns few or no results. Claude is told to report what was found and stop, without filling the gap from web search or model knowledge unless it asks first. It offers four options: broaden the query, try a different research tool, search the web with results tagged `[web search — verify]`, or flag the question as unverified and stop. A lawyer decides whether to accept lower-confidence sources.